Who deletes data from `slab/` and `media/` in a customer-owned Amazon S3 bucket? For an organization on Claude Platform in the Enterprise Frontier Safeguards (EFS) beta, Anthropic does. It holds off on a `slab/` object until the retention period has run out for all of that object's contents, so the last item to expire decides when deletion becomes possible. These deletes, under either prefix, go through the maintenance role.